What used to be a warning is now an exception for Bedrock users who never configured an AWS region. On 0.x of the `anthropic` Python SDK, such a client was created anyway and fell back to `us-east-1`. On 1.x, the line that builds the client fails with `ValueError`. The change covers the synchronous `AnthropicBedrock()` as well as the asynchronous `AsyncAnthropicBedrock()`.

```python
client = AsyncAnthropicBedrock()  # no region anywhere: raises ValueError on 1.x
```